Section 2.3.2 Known Potential Benefits, in the FDA clinical protocol template of the clinical-trial-protocol skill (Anthropic's anthropics/healthcare repository), covers physical, psychological, social, legal or any other potential benefits that study participation may bring to individual participants or to society in general. It asks for immediate and long-range benefits. Two things are excluded: payment to participants, whether offered as an inducement or as compensation for time and inconvenience, and the provision of incidental care.